**I had the impression that the dbt plugin for Claude was only for looking around a project and couldn't kick anything off. Is that right?**

That impression is mistaken. Browsing is one of three capabilities that the dbt plugin's listing in the Claude marketplace describes. The first is indeed exploratory: you can browse dbt models, sources and lineage. The second is querying metrics from the dbt semantic layer. The third is triggering jobs on the dbt platform, so the plugin can start work as well as describe the project. The listing sums up the range as discovering, querying, running and managing dbt projects directly from Claude.